**The Pinecone Plugin for Claude Code**

Pinecone is a vector database, and the Pinecone plugin brings it directly into the Claude Code workflow. The plugin appears in the Claude plugin marketplace on claude.com. Its listing describes a toolkit with three purposes: managing vector indexes, querying data with natural language, and rapidly prototyping semantic search applications. A developer can do all three without leaving the editor.

The listing also names its intended audience: developers who are building semantic search, recommendation systems and RAG applications. RAG stands for retrieval-augmented generation, in which a model answers with the help of retrieved data.

The plugin gives access to the Pinecone MCP server. MCP is the Model Context Protocol, and an MCP server supplies tools that Claude can call. Through this server, Claude can create indexes, describe them, upsert to them and query them. To upsert a record is to insert it, or to update it if it already exists. The server has seven tools:

- `list-indexes`
- `describe-index`
- `describe-index-stats`
- `search-records`
- `create-index-for-model`
- `upsert-records`
- `rerank-documents`

Read by their names, the tools cover inspection (the first three), retrieval (`search-records` and `rerank-documents`) and changes to stored data (`create-index-for-model` and `upsert-records`).